An automated website-testing service sends an agent through each client's checkout flow overnight. Its developer has been running a separate watchdog script that estimates spending and kills runs that look expensive, and she would like the platform to enforce the limit instead.

Claude Managed Agents offers a session budget for this: an optional hard spend ceiling on one session, passed in the `budget` field. It has to be part of the create call. A session that started without a budget cannot be given one later, and the attempt returns a 400, so the runs already in flight stay uncapped. New runs get the ceiling from the start, shown here with the Python SDK's beta sessions API:

```python
session = client.beta.sessions.create(
    agent=AGENT_ID,
    environment_id=ENVIRONMENT_ID,
    budget={
        "type": "limit",
        "max_list_cost": {"amount": "800", "currency": "USD"},
    },
)
```

The amount is in cents, so `"800"` caps the run at $8.00.